**Every web call from a roster agent fails with `url_not_allowed`**

*Q: Odd one. In a multiagent Managed Agents session my research agent still has its web tool, but each call errors with `url_not_allowed`, even for sites on its own allow-list. Any ideas?*

Compare its `allowed_domains` with the coordinator's, and with those of any agent that called it. Claude Managed Agents intersects the allow-lists along the path to a thread. When the lists are disjoint, say `arxiv.org` on the roster agent and `example.com` on the coordinator, no host survives the intersection.

The tool is not removed in that case. It stays available, every call fails with `url_not_allowed`, and the tool description tells the model about it. Keep each roster agent's allow-list inside the coordinator's, for example `docs.example.com` under a coordinator that allows `example.com`.